**When my coding agent has to read a dozen files, I'd like it to split the work among helper agents, but Claude Opus 4.8 mostly does everything itself. Can a prompt shift that?**

Yes. Those helpers are called subagents, and Claude Opus 4.8 tends to spawn fewer of them by default. The behavior is steerable: give the model explicit guidance on when subagents are desirable. Here is a toy example for a coding use case:

```text
Do not spawn a subagent for work you can complete directly in a single response (e.g. refactoring a function you can already see).

Spawn multiple subagents in the same turn when fanning out across items or reading multiple files.
```

The second sentence covers your multi-file case, while the first keeps Claude Opus 4.8 from delegating small jobs it can finish directly.